The cwc-makers plugin for Claude Code automates most of the setup of an M5Stack Cardputer-Adv, but its onboarding includes one physical step that the user performs by hand. That step is pressing the download-mode button, which sits on the back of the device. Claude walks the user through the button press as part of the onboarding that `/maker-setup` starts.